The rollout date is near, yet two teams at Andre's agency report that they still can't use Claude. Andre is a tenant administrator for Claude for Government, responsible for the deployment across every organization, and he has been clicking through settings pages one at a time, guessing at the cause.

The Readiness page of the tenant admin portal is built for this question. It shows what is blocking the tenant's organizations from using Claude, and for each item it shows where that item is resolved. Andre opens Readiness, reads the blocking items, and goes to the place indicated for each one to fix it. The page is part of the tenant admin portal, which only tenant administrators can open, so the team owners who reported the problem can't check it unless they are also on that list.